Each new client project at a web agency gets its own repository, and the kickoff checklist includes "add it to what Claude in Slack can edit". People forget that step.

A wildcard entry in a Claude Tag Bundle can replace it. In the Bundle's write access list, `repositories`, an entry such as `acme/*` names every repository that the GitHub App reaches in the `acme` GitHub organization. It also covers repositories that the GitHub App reaches there later, so a new project is included once the app reaches it. On a GitHub Enterprise host, the form is `host/owner/*`.

Wildcards are allowed only in the write access list; the read-only list doesn't take them. A repository that the app doesn't reach stays outside the wildcard. The Claude Tag API is in beta, for Claude Enterprise organizations only.